**How much does session length matter when deciding whether to manage an agent's context?**

It decided the outcome in Anthropic's Claude Sonnet 5 measurement of August 19, 2026. The test ran a 20-issue triage job and a long variant, each with prompt caching and input trimming already on, then added one context lever at a time. The prune, which rewrites oversized search results, had no effect on the 20-issue job and cost 39% less on the long one. Compaction, which fires at an input-token threshold, cost 7% less on the 20-issue job and 32% less on the long one. Anthropic's comparison counts any change under 10% as no change, so neither lever registered a saving on the short job. Each figure is the mean of three runs.